**Which exchange fields get a secure-storage note**

Four words in a credential field's name trigger a note that the value will be stored securely: "secret", "private", "signing" and "passphrase". Fields that a user may leave out, an OKX sub-account being the example given, are instead to carry a clear `(optional)` label. Claude receives both instructions for the point at which it asks for exchange credentials, from the tres-wallets-upload skill of the TRES Finance plugin for Claude Code.